# Troubleshooting: finding the cause of a failure in a Managed Agents session

**Symptom.** A Claude Managed Agents session did not produce the expected work, and you need to know whether a tool, the model or an MCP server was at fault.

**Where to look.** Request the relevant event types from the Claude API's beta List Events endpoint:

```http
GET /v1/sessions/{session_id}/events?types[]=session.error&types[]=agent.tool_result&types[]=agent.mcp_tool_result
```

**Check the tool results.** Both `agent.tool_result` (built-in agent tools) and `agent.mcp_tool_result` (tools from an MCP server) have an optional `is_error` field that is a boolean or null. They also have an optional `content` array of text, image, document or search result blocks. Either field can be missing, so read them defensively.

**Check `error.type` on `session.error` events.** Three types point to the model request:

- `model_overloaded_error`: the model is currently overloaded. This one is emitted after automatic retries are exhausted.
- `model_rate_limited_error`: the request to the model was rate-limited.
- `model_request_failed_error`: the request failed, and neither overload nor rate-limiting was the reason.

Two types point to an MCP server:

- `mcp_connection_failed_error`: the connection to the server could not be made.
- `mcp_authentication_failed_error`: authentication to the server failed.

Each MCP error names the affected server in `mcp_server_name`, next to `message` and `retry_status`.

**If the type is `unknown_error` or one you have never seen.** `unknown_error` is the fallback variant for an unknown or unexpected error during session execution. A client that doesn't recognize a new error code can still act by matching on two fields alone: `message`, the human-readable description, and `retry_status`, which says what the client should do next.